A developer working through the Claude Academy course on Claude with Google Cloud's Vertex AI has a prompt meant to produce food plans for athletes. It opens with "What should this person eat?" and he wants to know how to strengthen it without rebuilding everything.

The course applies the clear and direct technique to exactly this weak prompt. Clear means simple language that states the task; direct means an instruction that starts with an action verb instead of a question. The opening line is rewritten as:

```
Generate a one-day meal plan for an athlete that meets their dietary restrictions.
```

He replaces his question with this instruction. It begins with the verb "Generate" and explicitly defines the task, where the original left the desired output unstated.